`--git-ssh-rewrite <host>` has the Claude Code self-hosted runner convert `https://<host>/...` source URLs to `git@<host>:...` before cloning. Use it for git hosts that accept SSH only. It is repeatable, unset by default, and flag only, meaning no environment variable sets it. The runner is the process that executes Claude Code cloud sessions on your own hosts; self-hosted environments are in public beta on Team and Enterprise plans.

```bash
claude self-hosted-runner --environment-secret-file /etc/runner/secret \
  --git-ssh-rewrite git.example.com
```